RFC 8785 (https://www.rfc-editor.org/rfc/rfc8785) specifies the JSON Canonicalization Scheme, and Anthropic's Access Transparency transparency log uses that scheme for its leaves. The log is a beta feature read through the Compliance API, and its endpoints and response shapes can change during the beta. A leaf is the log's entry for a single event: each `anthropic_access` or `cmek_preserve` event recorded for the organization after its log was created becomes one. The first byte of a leaf entry is the leaf version, which says which set of fields the leaf commits to.